**Mid-session change and persistence in openshell-policy**

In the openshell-policy reference (anthropics/claude-quickstarts), network rules are the only rules that change during a session, which is how NVIDIA OpenShell is designed. A filesystem change goes into `base.yaml` and requires a new signature. What the design learns about an agent's needs carries across sessions through four things: a `policy.yaml` for each profile (kind of agent), the ledger, promotion of grants with session ids generalized, and `revoked.txt`. That last file ensures that grants removed by `shrink` stay removed.